**Q: How is a Claude for Legal infringement triage skill supposed to deal with a design patent when its workflow was built for utility patents?**

The skill itself should handle the distinction. According to the contributing guide for anthropics/claude-for-legal, the skill should branch on the patent's D-prefix, which marks a design patent, and route the question to the ordinary-observer test.

What the guide warns against is a design patent question passing triage only because "Scaffolding, not blinders," one of the shared guardrails in the plugin's CLAUDE.md, lets the model override the utility-patent workflow. The case is one of the guide's examples of its wider rule: correct behavior belongs in the skill's own SKILL.md, and guardrails are there as a net for what the skill missed.